**Q: My plan is to have my MCP server offer skills only when the client's capabilities mention the Skills extension. That seems like proper negotiation. Any problem with that for Claude?**

Yes, remove that check. An MCP server that serves skills to Claude should declare the Skills extension (`io.modelcontextprotocol/skills`) and answer `skills/list`, `skills/get`, and `resources/read` even when a request's client capabilities don't name the extension.

Claude Code v2.1.332 or later names it on `skills/list` and `skills/get`. Claude Code can load skills from some servers starting at v2.1.331, which is one version earlier than that.

Expect one more request too. Claude Code also calls `resources/list`, and an empty list is enough as the answer.